`"drop_block"` is a value for `prefix_mismatch_behavior` (`prefixMismatchBehavior` in Java and PHP, `PrefixMismatchBehavior` in C# and Go) in Messages API requests to Claude Sonnet 5.6. It is meant for conversations where an edit to earlier turns is unavoidable. It is a beta option that needs the `thinking-binding-controls-2026-08-01` beta header, and you keep it set until that conversation ends. Use it only as a stopgap, since dropped thinking blocks can raise output tokens.

```json
{
  "model": "claude-sonnet-5-6",
  "max_tokens": 16000,
  "thinking": {
    "type": "adaptive",
    "block_binding": { "prefix_mismatch_behavior": "drop_block" }
  },
  "messages": [{ "role": "user", "content": "..." }]
}
```